A support writer for a meditation-timer website is drafting a help article on what people see after they click the Claude login button. She asks the developer two things: which permissions are shown, and whether individuals must pick a company first.

Both answers follow from the scopes, the permissions that the app requests through Sign in with Claude. The site asks for `openid email`, so the approval page at `auth.claude.com` lists two items: **Confirm your identity** and **Share your email address**. On the second question, the page doesn't ask the user for an organization when the scopes are `openid`, `email` and `profile`. Her statement therefore holds even if the developer later adds `profile` to receive names.

Because Sign in with Claude is a Beta Service whose behavior can change, she dates the article and plans to compare it with the live page again.